Computer use, the beta feature of Claude Duet for Mac that lets Claude operate apps the user allows, carries specific risks. Claude takes screenshots as it works, even if the Mac is locked, and saves them with the conversation. It can do anything the allowed apps can do, including changing or deleting files anywhere on the computer. What appears on screen can contain instructions meant to mislead Claude, which is called prompt injection. Claude can make mistakes, no safeguards are perfect, and some actions can't be undone.